**Q: Setup is waiting for me to put my Cardputer-Adv into download mode, and I honestly can't find the buttons. Where are they, and what do I press?**

Both buttons, BtnG0 and BtnRST, are on the back of the Cardputer-Adv. They are small and flush-mounted, and a fingernail is often the easiest way to press them. In the m5-onboard skill from Anthropic's cwc-makers plugin, `onboard.py:_wait_for_download_port` prompts for this sequence during the FLASH stage:

1. Press and hold BtnG0.
2. Briefly press BtnRST.
3. Release BtnRST first.
4. Keep holding BtnG0 for about 1 more second.
5. Release BtnG0.

The screen should now be fully dark. If the device reboots into UIFlow instead, BtnG0 was released too early, and the coaching retries and tells you to hold it longer.